**Q: After Claude writes a file, can I tell whether it made a new one or clobbered something that already existed?**

Yes. Check the `type` key in the output of the `Write` tool, the file-writing tool in the Python Agent SDK. A value of `"create"` means the call produced a new file, and `"update"` means it overwrote an existing one. The same output carries `filePath`, naming the file that was written, and `content`, the text that was written. There is also an optional `userModified` bool, which says whether the user edited the proposed content before accepting it. Since that key is optional, read it with `.get()`:

```python
# output is the Write tool's output dict
if output["type"] == "update":
    print("Overwrote", output["filePath"])
edited = output.get("userModified")
```